A developer building a homework helper for high school physics wants students to watch the approach take shape on screen, with the final solution appearing afterward. She has the idea clear but wants a worked sample to follow before writing her own.

Claude Platform's thinking documentation has one, titled "Streaming thinking summaries". Thinking is the work Claude does before it answers, and this example shows a summary of that thinking as it arrives, then the answer. That order matches her screen design. The example is at https://platform.claude.com/docs/en/build-with-claude/thinking/examples/streaming-thinking-summaries.

She should label the first panel as a summary. The text in a thinking block is written by a different model from Claude's full thinking, and it keeps the key ideas. It isn't the raw thinking, and no value of the `display` setting returns the raw version.